Zero Data Retention (ZDR) eligibility is available for Claude's web tools in two setups. The first uses the basic versions, `web_search_20250305` and `web_fetch_20250910`. The second uses a `_20260209` or later version with `"allowed_callers": ["direct"]`, which switches off dynamic filtering, the step that relies on code execution. Neither setup controls third parties: when Claude fetches a page in a ZDR-eligible web fetch configuration, that site's publisher might retain any parameters passed to the URL.